**I picked a short lifetime for my Claude API key while testing, figuring I'd extend it once the project got real. Where's the option to push the date back?**

That option doesn't exist. A Developer API key, which is the secret your code uses to call Claude, gets its lifetime from the **Expires** setting you choose in the Claude Console when creating it, and you can't change that setting afterward. To have a key that lasts longer, go to `platform.claude.com/keys/api-keys`, click **Create key**, and choose the **Expires** value you need for the new one. Then put the new key in `ANTHROPIC_API_KEY` so that the SDK and the CLI read it.